Someone tracking Claude API spend may find that one call involved more than one model. That happens when a safety classifier refused the first model's attempt and the API tried the request again elsewhere, possibly on up to three listed models in turn. How each attempt was billed can be read from the response to that call. The feature behind this is server-side fallback, a beta enabled by adding the `fallbacks` field under the `server-side-fallback-2026-07-01` or `server-side-fallback-2026-06-01` beta.